**Knowing where an extracted plan came from**

A label reading "Write tool capture (no XML tags)" means the plan came from an untagged Write tool call, whereas "Write tool capture" means it sat inside `<plan>` tags. Likewise, "message stream" marks a tagged plan in streamed text and "full message content (fallback)" marks untagged streamed text. These strings are the `source_description` half of the `(plan_text, source_description)` tuple that every plan-extraction helper returns in the Claude Cookbook's September 2025 chief of staff notebook, written with the Python Claude Agent SDK and its plan mode (`permission_mode="plan"`).

```python
plan_text, source_description = extract_plan_from_write_tool(write_tool_content)
```